A self-hosted Claude Managed Agents server that relies on the Claude API for model calls verifies its model-call credential with that API as it starts up, and repeats the check at 60-second intervals. These requests trigger no inference and include none of the three `anthropic-managed-agents-*` ID headers for session, agent, and environment. To run the check on a different schedule, change `health.check_interval`.